Two downloads come before acceptance when an organization turns on HIPAA coverage for the Claude API by itself: the Business Associate Agreement (BAA) and the HIPAA Implementation Guide. Downloading one document unlocks the next step. Whoever accepts does so as the organization's authorized legal representative, and the specific BAA version downloaded is the one the enablement is tied to. This sequence is the Claude Console's self-serve path to HIPAA readiness.